**The session count stops at one page**

A consultancy's utilization dashboard shows complete user and group totals from the Claude Compliance API, yet its session total never grows past the first page. The loop treats a missing `has_more` field as false, and the session endpoints do not return `has_more` at all.

On endpoints that paginate with the opaque `page` token, the client passes the previous response's `next_page` value unchanged and stops when `has_more` is `false`. On the session endpoints, the stop signal is a `next_page` of `null`. In Python, given a parsed response body:

```python
def next_token(body):
    if body.get("has_more") is False:
        return None
    return body.get("next_page")
```

The dashboard sends the returned token as `page` and ends when the function returns `None`. Altering the token risks a 400 `invalid_request_error`.